Midway through a rewrite of a museum audio-guide backend, a Go developer swaps the regex flavour of Claude's tool search for the BM25 one. He renames the struct and then has to find the value that identifies it.

In the Anthropic Go SDK, `ToolSearchToolBm25_20251119Param` needs its `Type` set to `anthropic.ToolSearchToolBm25_20251119TypeToolSearchToolBm25_20251119`:

```go
search := anthropic.ToolSearchToolBm25_20251119Param{
    Type: anthropic.ToolSearchToolBm25_20251119TypeToolSearchToolBm25_20251119,
}
```

The underscore between `Bm25` and `20251119` appears in the struct name and in both halves of the constant, whereas the regex names have no underscore. Deleting the field is not a shortcut: for the tool-search params, `Type` is a string enum that the developer must set, so the empty `{}` form used by other Anthropic-defined tools is not enough. The finished param is wrapped in `ToolUnionParam` with the matching `Of*` field.